**Q: Nobody here ever turned on sharing restrictions in our Google Cloud org, which we created in 2025. So I can skip that check for Claude's EFS bucket, right?**

Don't skip it, because the restriction may be on without anyone choosing it. Google Cloud organizations created on or after May 3, 2024 have domain-restricted sharing by default, and it limits IAM grants to members of your own organization.

The Terraform file for Enterprise Frontier Safeguards (EFS, in beta) customer-owned storage grants access to Anthropic's service accounts, which are outside your organization. With the restriction on and the required accounts not allowed, the apply halts with an error such as "One or more users named in the policy do not belong to a permitted customer." Allow Anthropic's accounts and your project's Cloud Storage service agent before you apply.